**Credit token: its effect on streamed retries**

The credit token is a value that a Claude refusal can carry under the `fallback-credit-2026-07-01` beta. The client-side refusal fallback middleware (beta) uses its presence to decide on streaming retries. A streamed refusal that has a token is retried in all seven SDKs: Python, Go, PHP, TypeScript, C#, Java, and Ruby. A streamed refusal that lacks one and arrives partway through the output is never retried in any of them, and your code receives it.